Agentic tool use and conversational agents are two workloads that gain from Claude's prompt caching, which lets the API resume from a stored prompt prefix. In agentic tool use, multiple tool calls and iterative code changes typically need a new API call at each step, and caching enhances performance across those steps. For conversational agents, caching reduces cost and latency in extended conversations, especially ones with long instructions or uploaded documents.